`jwt_lifetime_seconds` sets how long the JSON Web Token (JWT) of a Claude Tag `oauth2_jwt_bearer` credential is valid, and it must be 1–3,600. The fields `token_endpoint`, `issuer`, `audience`, `subject` and `scope` are limited to 4,096 bytes each. The Claude Tag API, in beta for Claude Enterprise organizations only, returns `400` with no error code for a request outside any of these limits.